Ravi Chanda writes an internal guide to Claude Code for his colleagues. His screenshot of the fast mode dialog on Opus 5.5 shows a preview label in the title, yet a teammate on a newer version says the label is gone and asks if something is wrong.

Nothing is broken. Claude Code 2.1.304 removed the "(research preview)" label from the `/fast` dialog title on Opus 5.5. Ravi can confirm it by updating, switching to Opus 5.5, and running:

```
/fast
```

The dialog title no longer carries "(research preview)". The changelog entry covers the title on Opus 5.5 only, so Ravi retakes that screenshot and notes in his guide that the label disappeared in version 2.1.304.